`webinar:<action>:<resource>` is the naming pattern for Zoom webinar OAuth scopes in the granular-scopes reference of the Zoom plugin, part of Anthropic's knowledge-work-plugins repository. The action is read, write, update or delete. Most webinar endpoints list three variants of a scope: a base form, a form ending in `:admin` and a form ending in `:master`. The Get a webinar registrant endpoint shows all three:

```
webinar:read:registrant
webinar:read:registrant:admin
webinar:read:registrant:master
```